Stream recovery on Claude 4.6 and later models follows a capture, construct, resume sequence in the Messages API:

1. **Capture:** save all content that was successfully received before the error occurred.
2. **Construct:** create a new API request with a user message that contains the partial response and an instruction to continue.
3. **Resume:** stream the rest of the response from where it was interrupted.

The sequence does not cover streams with structured outputs or strict tools. For those, the partial output is discarded and the request is sent again.